**How to start using the Omega Point connector for Claude**

Omega Point is an investment intelligence platform, and its connector gives Claude access to the platform's portfolio analytics. These steps cover what is needed and how the connector is used.

1. **Have an Omega Point account.** The connector requires one.

2. **Add the connector.** Omega Point's page on the Claude marketplace has an "Add to Claude" link.

3. **Authenticate with your own credentials.** Each user signs in as themselves and sees only the data they are entitled to.

4. **Know the tool names.** The connector exposes five tools: `describe_tool`, `list_tools`, `list_write_tools`, `run_tool` and `run_write_tool`.

5. **Ask in plain language.** Omega Point says that questions are put in ordinary words and that Claude returns deterministic answers that tie out to the Omega Point platform, meaning that they reconcile with it.

6. **Bring your own signals if you have them.** Omega Point can host three kinds of customer material: proprietary quant scores, per-security exposures and custom classifications. It calls these hosted collections content sets. Their purpose is to let a whole team analyze from one shared source of truth, and they sit alongside Omega Point's partner data ecosystem.

The account and the personal credentials are requirements of the connector. Hosting content sets is an additional capability for teams that have signals of their own.